What does great prompt caching look like? Anthropic announced that it would answer this question with a live demo at Code with Claude, as part of a session on cutting cost, managing context and boosting intelligence with its latest platform capabilities. The session that promises this prompt caching demonstration is "Getting more out of Claude Platform," listed on claude.com.